A meeting-notes company automates onboarding with a service account. When a client brings its own bucket and encryption key, the developer wonders whether the automation can update those settings, and what to do about a 404 seen in an early attempt.

The company runs Enterprise Frontier Safeguards (EFS, in beta) on Claude Models on Google Cloud (Google managed). A customer-held key and bucket are set on the end customer's user profile with the data controls API, also in beta. Updating these settings takes the access token of a user or service account with the admin role in the company's Anthropic organization. The service account therefore qualifies if it holds that role, and an admin user's token is equally valid. If the calls return a 404 error, the next step is to ask the account team.